Marta, a data analyst at a publishing house, has a large backlog of book descriptions to run through Claude. Her colleagues have also built a chat tool that gets much of its input from cache reads. She has heard that sudden growth in usage can be capped and wonders which of this work counts.

The cap she heard about is the Claude API's ramp limit, which restricts how fast an organization's token usage on a model can grow. Anthropic's changelog entry "Claude API adds ramp limits" names two exceptions. Cache reads don't count toward ramp limits, and the Message Batches API isn't subject to them.

If Marta submits her backlog through the Message Batches API, ramp limits don't apply to that job. In the chat tool, the cache reads are left out of the usage that ramp limits measure.